**Telling how a message reached a remote session**

A remote session can receive messages from outside its own turns: an event such as a Slack post, a notice from another session or the server, or an item placed in its notification queue. When the transcript is read through the Claude Compliance API at `GET /v1/compliance/apps/sessions/remote/{claude_remote_session_id}/messages`, these routes are labeled `poll_event`, `session_notice` and `queued_notification`. A fourth label, `unknown`, covers routes that the current API version does not yet describe, and unrecognized labels should be handled the same way. The label is the `type` of the entry's `delivery` object, a field that can also be null.